An account executive hears that his company may automate first replies to prospects, and he wonders what he would do all day and whether buyers would come out less informed. Carl Johnson, a sales development leader at Anthropic, reported on both points on September 30, 2026, drawing on Anthropic's buying agent, a Claude-powered chat built on Claude Managed Agents (beta). Many of Anthropic's new self-serve Enterprise customers talked to the agent before buying, and the team found that those who did had a better understanding of what they were buying. For the sales team, Johnson said, the agent made it possible to focus the majority of time and energy on three activities: educating customers earlier in their buying journey, holding more live customer conversations, and spending time in person at events.